**Q: My C++ app calls `joinSession()` in the Zoom Video SDK for Windows. The call looks fine, but then nothing happens: no join event and no error. What's going on?**

A: Most likely your application isn't processing Windows messages. The Zoom plugin's video-sdk/windows skill calls a missing Windows message pump the #1 issue behind session joins that hang with no callbacks. A message pump is the loop that pulls messages from the Windows queue and dispatches them. The SDK uses Windows messages to deliver callbacks such as `onSessionJoin()` and `onError()`. Without a pump, `joinSession()` appears to succeed but those callbacks never fire, which is why you see neither a success nor a failure. Every Windows application using the SDK must process Windows messages.